A site reliability engineer wants to adjust one detail of how Anthropic gets the signing keys for his company's identity provider. He plans to send just that detail and expects the rest of the key settings to be merged in.

That plan doesn't match how the Claude API's Update Federation Issuer endpoint treats keys. `POST /v1/organizations/federation_issuers/{federation_issuer_id}` is a partial update of a federation issuer, the record of a trusted external OIDC provider, but the `jwks` parameter is replaced as a whole. Setting `jwks` swaps out the issuer's entire JWKS (signing key) configuration at once. The value is one of three types, JWKSDiscovery, JWKSExplicitURL or JWKSInline, or null. He should therefore send the complete JWKS configuration he wants the issuer to end up with, using an OAuth access token with the `org:admin` scope.